Marta, a magazine editor, has Claude pass a fact-checking request to one of her team's agents. She sees two tool calls for one question and asks her developer why sending the message wasn't enough.

Her setup uses the TypeScript MCP server for Claude Managed Agents (`managed-agents/mcp-server-typescript` in anthropics/claude-quickstarts). There, Claude in Claude Desktop, Claude Code or claude.ai talks to an agent in two steps. First it calls `send_message`, which posts to `POST /v1/sessions/{id}/events`. Then it calls `wait_for_idle`, which streams the session's `…/events/stream` until the session is idle.

The second call is the one that brings the answer back. `wait_for_idle` returns the agent's reply text along with the reason the turn stopped. It is the server's shim from a stream of events to a request and response, so Marta should expect the pair each time Claude asks an agent something.